**Logging and calling the API from a custom clone script**

A clone script in a Claude Code self-hosted environment, a public beta on Team and Enterprise plans, may need to label its logs or make session-scoped Anthropic API calls. The runner equips the `checkout` hook for both. For correlation it has the session ID twice: tagged as `session_...` in `CLAUDE_RUNNER_SESSION_ID`, and as a canonical UUID in `CLAUDE_RUNNER_SESSION_UUID`. For API calls it has `CLAUDE_RUNNER_API_BASE_URL` and `CLAUDE_CODE_SESSION_ACCESS_TOKEN`. With a self-hosted Agent Proxy in front, the hook can neither verify that token nor send it beyond a git fetch from Anthropic-managed git unless the runner registers directly.